**Reviewer's checklist for a litigation-legal matter briefing**

Several parts of a briefing from the `matter-briefing` skill depend on the state of the matter and on what the user asked. The skill belongs to the `litigation-legal` plugin in Anthropic's claude-for-legal repository. An attorney reviewing a briefing can check it against the skill's instructions as follows.

- **Recent changes.** "What's changed recently" should draw the last 3-5 entries from `history.md`, the matter's event log, with the most recent first. Where the history is thin, the briefing should say so.
- **Exposure.** Look for the range and any movement since intake. If the matter is reserved, the current reserve should appear, along with whether recalibration is overdue.
- **Risk re-assessment check.** This part should consist of questions, because the skill calls it "a prompt, not an answer." Three are expected: whether the `risk:` rating still fits, whether the `materiality:` category still matches (new facts might push toward reserve or disclosure), and whether a new stakeholder is needed. The skill's example is the CISO, or chief information security officer, becoming relevant after a discovery development.
- **"For the conversation."** Expect this part only when the user gave a purpose, such as a call with outside counsel. It should then list questions to ask, decisions to get and updates to extract. Its absence is correct when no purpose was stated.
- **Tone and length.** The skill tells Claude that the briefing is not marketing. Known facts are stated, unknowns are flagged, and nothing is added as padding. A newly opened matter with thin history should yield a short briefing.